Priya leads a small engineering team at a logistics company, and the team plans to build with Claude on Amazon Bedrock. She has been pasting scattered blog links into a shared note, but the links jump from topic to topic with no order.

Claude Academy has a course that fits her need, called "Claude with Amazon Bedrock". It opens with a course introduction and an overview of Claude models. It then moves through eight subject areas: working with the API, prompt evaluations, prompt engineering, tool use, Retrieval Augmented Generation, features of Claude, the Model Context Protocol (MCP) and agents.

Priya can replace her link collection with this single course. Her team can follow it in the listed order, starting with the model overview and reaching agents at the end.